Claude Managed Agents lets one agent combine several capabilities in a single run. Consider an agent tracking prices across a company's SaaS tools. It searches the web for current pricing pages, runs a cost analysis in Python inside the sandbox (the isolated container where the run happens), uses an Excel spreadsheet skill, and writes an executive summary.